The Claude Admin API's legacy reports, `GET /v1/organizations/usage_report/messages` and `GET /v1/organizations/cost_report`, call for different speeds depending on why you are sending requests. Polling, meaning checking again and again for new data, should stay at about once a minute. Paging through one result, by following `next_page` while `has_more` is true, is allowed to move faster than that.